**Q: If I connect to several servers in one MCP Inspector tab, does each one take its own connection to the backend?**

No. Each tab of the MCP Inspector web client holds exactly one open event stream to the Inspector's Node backend, the process that owns the actual MCP connections. Every session that the tab opens is routed onto that single stream.

The design follows from a browser limit: only six HTTP/1.1 connections are allowed per host, and all tabs of the same origin share those six. Adding sessions inside one tab therefore adds no held streams, while adding tabs does. Open enough Inspector tabs and the browser's pool can still run out.